Auctioneers at a livestock market want to open their own video sessions from a phone app. The developer, Hanne, sees that the call for opening a meeting asks for an "access token" and wonders whether she can reuse the one she passed during setup.

The two are listed as different credentials. The Zoom plugin in Anthropic's knowledge-work-plugins repository (`partner-built/zoom-plugin`) explains that, in the Zoom Meeting SDK React Native wrapper, the `zoomAccessToken` given to `startMeeting` is a ZAK token, the token used for starting a meeting as the host. The setup value, `jwtToken` in `initSDK`, is a Meeting SDK JWT that serves SDK authorization.

For an auctioneer acting as host, Hanne passes the ZAK token this way:

```
startMeeting(zoomAccessToken=ZAK, meetingNumber)
```